Trying to standardize a biotech company's Slack workspace, a developer sends a new `settings.environment_id` and is refused, even though the target environment is an ordinary one. The Claude Tag API, a beta for Claude Enterprise organizations, answers `400` with the code `runner_pool_restricted`:

```text
settings.environment_id: this place runs on a restricted runner pool, which an organization owner changes in claude.ai
```

"Place" means a channel or workspace. The request would take this workspace off a restricted runner pool, and the API refuses that. Moving a channel or workspace onto such a pool brings the same code with another message:

```text
settings.environment_id: names a restricted runner pool, which an organization owner chooses in claude.ai
```

In both directions, the developer must ask an organization owner to make the change in claude.ai.